**What shares a pool? How Claude API limits group traffic**

To use a rate limit correctly, a developer needs its number and also its pool, the set of requests that count against it together. The Claude API draws these pools along different lines depending on the product.

*Pooled across models.* The Message Batches API has its own rate limits, and all models share them. Its requests per minute (RPM) limit to all API endpoints depends on the usage tier: Start gets 1,000, Build 2,000, and Scale 4,000. Changing the model in a batch doesn't open a new pool.

*Pooled across operations.* The Files API applies one limit to each organization for uploading, listing, retrieving, downloading, and deleting. Heavy listing reduces the room left for downloads, but it doesn't count against the Messages API limits.

*Split by kind of operation.* Claude Managed Agents has two per-organization limits, both independent of the Messages API rate limits. Create endpoints, for example those for agents, sessions, and environments, allow 300 requests per minute. Read endpoints, for example retrieve, list, and stream, allow 1,200.

*Pooled across a pair of models.* Fast mode requests, sent with `speed: "fast"`, have rate limits apart from the standard ones. Claude Opus 5.6 and Claude Opus 5.5 use a single fast mode rate limit between them on platforms where both models have fast mode.

A client-side throttle should follow the same boundaries. A file service needs one counter for all five operations, whereas a Managed Agents client needs one for creates and another for reads.